A tool handler in a Model Context Protocol (MCP) server may need details of the caller's verified token, such as its client ID or scopes. In v2 of the MCP TypeScript SDK it finds them at `ctx.http?.authInfo`; on the stdio transport this is undefined. The factory that builds the server gets the same data by destructuring its argument, as in `createMcpHandler(({ authInfo }) => ...)`. Both paths expose the verified `AuthInfo` object.

```typescript
// Inside a tool handler whose second parameter is ctx
const authInfo = ctx.http?.authInfo; // undefined on stdio
```